**Resubmitting a Claude Code prompt that contained a paste**

If you pasted a block of text into a Claude Code prompt earlier, then bring that prompt back from history and submit it once more, the whole paste goes out with it, so there is no need to paste again. This depends on the content still existing. Once it has been cleaned up it can't be resent, and Claude Code avoids passing along the bare placeholder, the literal string `[Pasted text #N]`.